**Confirming a token is yours, and what the console does not probe**

When you connect a gateway to Claude Tag, the console sends a probe; when you connect an authorization server's token endpoint, it sends none. That gateway-only probe is called the connection check. Separately, your authorization server has work to do on each identity token that Claude presents: making sure the token comes from your organization. That per-token verification goes by the name subject check.